**Q: Can tres-report-create also analyze the TRES Finance report for me, or does it stop at the download link?**

Analysis is the skill's optional Step 3, used when the user wants more than the link. The file is downloaded from the presigned URL and inspected locally with pandas:

```python
import pandas as pd, requests
from io import BytesIO

resp = requests.get("<presigned_url>")
resp.raise_for_status()
df = pd.read_csv(BytesIO(resp.content))
print(df.shape, list(df.columns))
print(df.head())
print(df.dtypes)
```

The tres-report-create skill tells Claude always to begin with `df.head()` and `df.dtypes`, then run the requested analysis with `groupby`, `value_counts`, `describe` or `pivot_table`. Money is formatted as `f"${value:,.2f}"`, and large frames are summarized rather than dumped row by row. For deeper per-report guidance, it points to the tres-report-analyzer skill.